The Enterprise Admin API key serves as the admin credential for Claude Enterprise organizations, the ones managed in claude.ai. Both the Admin API, which manages members, invites, and workspaces, and the Compliance API, which reads activity records, take this key in such an organization. Every other API named on the Enterprise Admin API key scopes page takes it as well. What a given key can reach depends on its scopes, and like any Admin API key, it can't call Claude.